Regular customers of a pizza chain reorder through a chat that never resets, so each request drags along months of old orders. The developers have standardized on the Haiku family and run one storefront on Google Cloud and another on Microsoft Foundry.

On-demand compaction lets the app replace that history with a summary whenever it chooses, such as after an order is delivered. The Messages API request adds `"compaction": {"type": "summarize"}` and the `compact-2026-09-04` beta header. The response is a signed `compaction` block instead of a reply, and that block opens `messages` from then on.

For a Haiku team the choice is Claude Haiku 5.5. It is the sole Haiku model listed for the beta on Claude Models on Google Cloud (Anthropic managed and Google managed) and on Microsoft Foundry (hosted on Anthropic or hosted on Azure), and it appears on all four.